**If every role is blocked from hard-deleting `slab/` versions, how do they ever leave the bucket?** *Experienced with S3, new to EFS.*

The lifecycle rules remove them, and nothing else can. In a customer-owned Amazon S3 bucket for Enterprise Frontier Safeguards (EFS, in beta), that guarantee rests on two conditions: versioning stays on, and the bucket policy keeps its `NobodyHardDeletesSlabVersions` statement, which denies `s3:DeleteObjectVersion` under `slab/` to all people and roles. While both hold, only the lifecycle rules can permanently delete an object version under `slab/`. Anthropic's roles can't weaken the arrangement, since they aren't able to change versioning, the bucket policy, or the lifecycle rules. If versioning is turned off or the statement is removed, the guarantee no longer applies.